Priya, a freelance-relations coordinator, spends Monday mornings going through her own inbox and calendar to work out which contractors need a reply. The job is hers alone, and she wants help from an assistant that works inside her accounts rather than as a separate team member.

In Claude Tag, the place to start is a direct message (DM) with Claude. A DM fits when you want Claude to act under your own account, in your own tools, on work only you will see. There Claude works as an extension of you. A channel is different: in a channel, Claude works under its own name.

Priya opens a DM with Claude and asks it to list the contractor emails still waiting on her. Anything Claude does in her tools is done under her name, so she reviews before letting it send or change something.